When may a client hand an agent its next graded job in Claude Managed Agents (beta)? Only after the job in progress has ended, because a session runs a single outcome at once. The signal is a `span.outcome_evaluation_end` event whose result is terminal (`satisfied`, `max_iterations_reached`, `failed` or `interrupted`); `needs_revision` does not qualify. The stop reason matters too. While the session sits at `requires_action` or is paused at `budget_reached`, it takes only settle events, and a 400 is the response to a chained `user.define_outcome`.